**What did the very first version of the QuickDesign CLI actually ship with?**

The roadmap in the README for `@quickdesign/cli`, the command-line interface for QuickDesign, marks v0.1 as complete with four pieces. Authentication came first, through browser OAuth with token fallbacks. The `spy` command covers Spy Brands, QuickDesign's competitor ad library of per-brand ads, cross-brand winners and this-week trends. The `image` command handles AI image generation. Last was a Claude Code skill, which lets Claude Code call `quickdesign …` on the user's behalf. Video, brand, ad-creator and design commands are listed under v0.2, and the `init` bootstrap under v0.3, so neither group belonged to v0.1.

A typical `spy` call looks like this:

```bash
quickdesign spy brands --search anything --limit 3 --human
```